`fast-mode-2026-02-01` is the beta header that certain models require for fast mode, the Claude Platform option for higher output tokens per second. For those models, a Messages API request carries the header alongside `speed: "fast"`. Since the requirement applies to some models and not all, two checks come before setting the speed: confirm that the chosen model has fast mode on the platform in use, and find out whether that model needs the header.